Taking over a hiking-trail recommender from a departed colleague, Mireille finds `budget_tokens` in its Claude Sonnet 4.6 requests and no notes. She wants to know what it is, where it is defined, and whether to keep it.

The field belongs to extended thinking, a deprecated Claude Platform setting for earlier models. It fixes a thinking budget where adaptive thinking isn't available. The API reference describes its request fields as `thinking_config_enabled` on `messages`.

Claude Sonnet 4.6 supports adaptive thinking and effort, and that pair is the migration target for requests that set `budget_tokens`. Mireille can therefore plan the move. The rules for thinking blocks, display, streaming and billing are the same for both thinking types. Had the app run on Claude Haiku 4.5 or Claude Opus 4.5, which lack adaptive thinking, the budget would have to stay.